**Handling joins and departures in a Zoom Video SDK web session**

A newcomer to a session may already have video on, and someone who leaves has a video element that needs cleaning up. In the Zoom Video SDK for Web, the first case is handled by calling `client.getAllUser()` and rendering video for every user with `bVideoOn === true`. The second is handled with `stream.detachVideo(userId)`, using the `userId` found in the event payload and the media stream held in `stream`. The join logic belongs in a listener for `user-added`, and the departure logic in a listener for `user-removed`.